**How Zoom's Virtual Agent Samples Connect Web Content to Native Code**

The Zoom plugin for Claude is a partner-built plugin in the anthropics/knowledge-work-plugins repository that helps plan, build and debug Zoom integrations. Its virtual-agent skill includes a reference, `samples-validation.md`, that records what was checked in two Zoom sample repositories on GitHub: `zoom/virtual-assistant-android-sample` and `zoom/virtual-assistant-iOS-sample`. Among the patterns it confirms as relevant, three concern the native bridge, the connection between JavaScript and the app's native code.

Timing comes first. The samples gate native bridge registration on an event named `zoomCampaignSdk:ready`, so the bridge is registered only after that event has fired.

The second pattern is the bridge contract itself. Two handlers make it up, and both sit under `window.zoomCampaignSdk.native`:

```
window.zoomCampaignSdk.native.exitHandler
window.zoomCampaignSdk.native.commonHandler
```

Event forwarding is the third. The samples pass the `support_handoff` event from the JavaScript side to the native side, in that direction.

Read together, the three patterns answer separate questions for a developer building a Virtual Agent integration on Android or iOS. The `zoomCampaignSdk:ready` event says when registration may happen, `exitHandler` and `commonHandler` are the handlers the bridge exposes, and `support_handoff` is an event that crosses from JavaScript to native. The validation lists these as patterns confirmed from the sample repositories it examined.